A sports-league scheduling company has a Go service and a Java service, and both create agents. The developer wants the server to judge each tool call, but in these typed languages a raw JSON snippet does not slot into the request, so he needs the right type.

The Claude Managed Agents `auto` permission policy, under which the server runs, denies or pauses each call, has its own type in both SDKs. In the Go SDK from version 1.72.0, it is set in the `PermissionPolicy` union:

```go
OfAuto: &anthropic.BetaManagedAgentsAutoPolicyParam{}
```

In the Java SDK from version 2.63.0, it is built and passed like this:

```java
.permissionPolicy(BetaManagedAgentsAutoPolicy.builder().build())
```

If either service is pinned to an earlier release, the choices are to upgrade the SDK or to build the request with cURL or `ant`, writing the policy as `{"type": "auto"}`.